**A `400` error from two betas on a memory store request**

On the Claude API, a call to `/v1/memory_stores` fails with status `400` when its beta headers look like this:

```http
anthropic-beta: managed-agents-2026-04-01,agent-memory-2026-07-22
```

The two endpoint-specific betas can't be sent together there. Claude SDKs avoid the conflict by sending the correct header for each endpoint. In hand-built requests, the fix is to drop `managed-agents-2026-04-01` and keep `agent-memory-2026-07-22`.